Add a Telemetry Destination Workspace is a POST endpoint in the Claude API's Organization group. It puts one workspace on the workspace list of a telemetry destination, which is an OpenTelemetry destination that the organization has registered. Two identifiers appear in the path: `destination_id` for the destination and `workspace_id` for the workspace being added.

```
POST /v1/organizations/telemetry_destinations/{destination_id}/workspaces/{workspace_id}
```